A custom role with the Directory management or Libraries permission lets an Owner on a Claude Enterprise plan delegate access to connector performance data. Apart from that delegation, a person needs Admin or Owner access on a Team or Enterprise plan. These are the access rules for the Claude connector observability dashboard, which Anthropic announced in public beta on June 8, 2026 for connectors published in Claude's directory.